**Q: I'm writing tooling that branches on how Claude Code is authenticated on a given machine. Which field reports that, and what is the full set of values I should handle?**

Run `claude auth status`, which prints Claude Code's authentication status as JSON, and read the `authMethod` field. It takes one of six values:

- `none`
- `claude.ai`
- `oauth_token`
- `api_key`
- `api_key_helper`
- `third_party`

```bash
claude auth status
```

Keep the default JSON output for this purpose, since the `--text` flag switches the command to human-readable output. If all your tool needs is a logged-in or logged-out answer, the exit code provides it: 0 when logged in and 1 when not.